"A field guide to Claude Fable 5: Finding your unknowns" (July 6, 2026) offers a diagnosis for long-horizon tasks that come back wrong. Author Thariq Shihipar of Anthropic says the user likely needs to spend more time defining their unknowns, or creating an implementation plan that allows the user and Claude to adapt through them. By unknowns he means the difference between what Claude is given (prompts, skills and context) and the actual codebase and constraints.